**Firm-wide summaries in the PointOne connector**

The PointOne connector for Claude includes a capability for authorized administrators: they can request firm-wide summaries. PointOne is an AI-powered timekeeping and billing-compliance platform for law firms, and its connector gives Claude access to the workspace of the signed-in user. A request for a firm-wide summary, like every other action through the connector, remains subject to the user's permissions, firm settings, ownership restrictions, and ethical walls.